Something odd happened in a wedding planning platform's Claude organization over the weekend, and a developer wants a timeline of activity. The pull comes back with nothing for those days, so he wonders whether flipping a setting now will fill in the gap.

It won't. On Claude Models on Google Cloud (Anthropic managed), the Compliance API records no activity events while it is off, and events from that period can't be recovered later. Turning it on only helps from that point forward. To change the setting for the Anthropic organization that account setup creates:

1. Open the Claude Console.
2. Go to `platform.claude.com/data-controls/compliance`.
3. Use the **Compliance API** toggle.

He can then read events through the Activity Feed in the API, which is called at the base URL without the workspace.